A graduate student on Claude Pro has finished her thesis and wants to tidy up. She has been copying old chats into a document by hand, her chat list is full of unhelpful titles, and she may close her account altogether.

Each of these jobs has its own article in the Consumers collection of the Anthropic Privacy Center (privacy.claude.com), which covers the Claude Free, Pro and Max plans. To replace the manual copying, she should read "Export your Claude data." For cleaning up the list one chat at a time, "How can I delete or rename a conversation?" is the match. Closing the account is handled in "Deleting Claude accounts." A fourth article, "Can you delete data sent via Claude?", addresses whether data she has sent through Claude can be deleted.